Managing OpenTelemetry API tracing destinations by code involves five kinds of request on Claude Platform: creating, listing, updating, deleting and testing. The requests deal with the destinations themselves and with the workspaces tied to them. All of them belong to the telemetry destinations API, which is scoped to the organization and is in beta.